An Azure subscription owner asked to approve a link to an Anthropic organization will want to know what becomes visible. The answer is the subscription's resources, its settings, and some data such as logs. That visibility comes from the verification setup shown in Anthropic's Verification Portal, which gives Anthropic the Reader role on the subscription being linked.